**Auto mode in Claude Code**

Auto mode is the Claude Code permission mode positioned between Manual mode, where you approve most actions yourself, and `bypassPermissions`, which skips most prompts and safety checks. Under auto mode, Claude keeps working without pausing for routine approvals. A classifier model reviews actions in a fixed order before they run. The sandbox is unaffected and still confines the shell commands that it wraps. Interactive terminal and VS Code sessions start in this mode.